**What is `lib/betafallback` for?**

*Came across this package in the Claude Go SDK. We already know about server-side refusal fallbacks for Claude Fable 5.2, so why does it exist, and when would we reach for it?*

It covers the platforms where the server-side beta isn't documented, which means anywhere other than the Claude API and Claude Models on Google Cloud (Anthropic managed). There, falling back to another model after a refusal is handled on the client by middleware from `lib/betafallback`.

Register it with `option.WithMiddleware(betafallback.BetaRefusalFallbackMiddleware(...))`. State is kept per conversation through `betafallback.WithBetaFallbackState(&betafallback.BetaFallbackState{})`.

One trap applies if your client uses a `bedrock.With...` or `vertex.With...` option: pass the middleware to `anthropic.NewClient` ahead of that option. Placed after it, or on a single call, it silently does nothing.